**Fixing `claude.ai rejected the session token` in Claude Code**

This error on a claude.ai connector is fixed in two steps, in this order:

1. Run `/login` to sign in again.
2. Reconnect the connector from `/mcp`, or type `/mcp reconnect <server>`.

Reconnecting before the new sign-in leaves the connector in the same state. The two reconnect methods report that premature attempt differently. The **Reconnect** option in the `/mcp` panel says `your claude.ai session token was rejected`, while the typed `/mcp reconnect <server>` command reports a successful reconnect even though the token is still rejected.